Charter buses for school trips get booked only after a coordinator approves each one. This time the trip is called off while the agent's booking request still sits in her approval queue, and the developer wonders whether the cancel handler should report a failure as it does for jobs in progress.

It should not. Claude Managed Agents (beta, header `managed-agents-2026-04-01`) treats the two cases differently in sessions with async tools. A custom tool call, which the client's own code answers, is ended by a denial as long as it is waiting for the client's confirmation. No `user.custom_tool_result` is sent in that case. The error result, with `is_error` set to `true`, is for a call that isn't waiting for confirmation and whose work the client has stopped. The handler therefore checks first whether the call is still unconfirmed, and denies it if so.